**My Code session was failing in Auto, so I flipped that same session to Manual. Still failing. Would Plan mode get me around it?**

It wouldn't. In Claude Desktop on third-party (3P), where the LLM gateway or its provider rejects requests for the provider's Auto mode review, a Code session whose turns have already failed keeps sending the review's `anthropic-beta` value. That's why switching it to **Manual** mode may not stop the failures; the Manual workaround means starting a new session, and even that doesn't work in every case.

**Plan** mode is no escape either. As long as Auto mode is available, Code sessions in **Plan** mode also ask for the review. Claude can also enter **Plan** mode on its own.